`shared/evals/report/SCHEMA.md` ships with the claude-api skill as the field reference for eval results of a Claude-powered application. It is the place to check when an eval runner produces results in a different shape from the one the skill's report builders read. Writing a custom adapter for such results is a feature of the full viewer, `build-report.mjs`, only. The lite builder, `build-report-lite.mjs`, which is always extracted with the skill, does not offer it.